# Worked example: from a product page to a folder of ads with the QuickDesign CLI

The QuickDesign CLI (`@quickdesign/cli`, documented in the quickdesign folder of the anthropics/claude-plugins-community repository) can turn a product URL into ad creatives from a terminal. This walk-through follows a marketer through one session.

**Step 1: read the brand.** A quick look comes from `brand scrape`, a synchronous call that returns colors, fonts, logo and description. The fuller `brand dna` runs the Brand DNA extraction via Claude over SSE (server-sent events). By default it prints the final JSON, and an agent can pass `--output events` to receive every frame as NDJSON (newline-delimited JSON).

```bash
quickdesign brand scrape <url>
quickdesign brand dna <url> --output events
```

**Step 2: study the product.** In the Smart Ad Creator group, `analyze` extracts the product name, images, features and audience. The `concepts` command lists the concept slugs that are available.

```bash
quickdesign ad-creator analyze <product-url>
quickdesign ad-creator concepts --human
```

**Step 3: check pricing.** Running `quickdesign cost` shows model pricing from the live registry. Given a model slug plus parameters such as `-d <sec>`, `-r <res>` or `--num <n>`, it computes the exact credit cost.

**Step 4: generate.** One concept is an async job started with `ad-creator generate`, which takes `--product-url` and `--concept <slug>`, with optional `--brand-kit`, `--wait` and `-o path`. For breadth, the marketer runs `ad-creator advantage-plus`, which fans out 16 concepts:

```bash
quickdesign ad-creator advantage-plus --product-url <product-url> --wait -o ./ads
```

Because `-o` names a directory here, each completed concept is saved as `./ads/<concept>.jpg`.